Picture an agent calling an order-lookup tool on an internal Model Context Protocol (MCP) server through Claude Managed Agents (beta). Anthropic already holds the tool's definition, because you declared it on the agent. It also gets the order ID passed as input and the answer your worker returns. The connection to the server itself goes from the self-hosted sandbox to your network. This arrangement, with the worker as MCP client, is called wrapping an MCP server as custom tools.